An IT coordinator named Dana gets three complaints about custom widgets, the Home Screen widgets that Claude for iOS makes in a chat. Each symptom has its own cause.

The first colleague can't find Claude in the Add Widget list at all. iOS hides the widgets of apps that require Face ID or Touch ID, so Dana has him touch and hold the Claude icon and tap "Don't Require Face ID."

The second sees Claude in the list, but no entry called Widgets. She needs to update to iOS 26.4 or iPadOS 26.4 or later, and also update the Claude app.

The third reads "This widget isn't available for this account." That message means his plan doesn't include widgets, which are in beta on the Pro, Max, and Ultra plans.